Rowan, Rocket Money's Claude-based financial assistant, takes questions in plain language and then does the work. Aaron Dignan, VP of Product & AI, gave examples in Anthropic's Q&A with the company: "How much did I spend on this? Can you negotiate this bill? Can you cancel this subscription?" He also said Rocket Money was about to roll out free-trial tracking. With that feature, Rowan reads the user's Gmail, notices that a trial has started, and sends a text the day before it renews.